Which container is crashing? A developer at a street-parking app can't tell. After a values change to the deployment that connects Claude to the permit-lookup server, each new pod shows `CrashLoopBackOff`, and she has read only one container's current log.

For a Claude Enterprise MCP tunnel on Helm, that status calls for the previous logs of two containers, the tunnel client and the proxy:

```bash
kubectl -n mcp-tunnel logs <pod> -c tunnel-client --previous
kubectl -n mcp-tunnel logs <pod> -c mcp-proxy --previous
```

She corrects the value that the error names and applies the change. The commands use the default install name, `mcp-tunnel`, so another install name goes in its place.

The similar-looking `Init:CrashLoopBackOff` is a separate case, diagnosed from the `check` container's log. Either way, the stalled rollout needs correcting immediately, since old pods serve only until they restart.